**Is `page` a page number on the RBAC group members call?**

*Question:* I've used plenty of APIs where `page=2` gives the second page. I expect the same from the Claude API when listing RBAC group members. Correct?

*Answer:* Not here. On the beta List RBAC Group Members endpoint, `page` is an optional string query parameter that takes a token, not a count. Set it to the `next_page` value from the previous response to fetch the following page of members. Your first request leaves `page` out. If that response contains `"next_page": "eyJjdXJzb3IiOiAicmJhY19ncm91cF8wMSJ9"`, the next request is:

```
GET /v1/organizations/rbac_groups/{rbac_group_id}/members?page=eyJjdXJzb3IiOiAicmJhY19ncm91cF8wMSJ9
```

As with the rest of the RBAC Groups API, only Claude Enterprise organizations have access.